One of the first command-line agents able to run commands and read files through direct terminal access was "agent mode," a feature of the Warp terminal. It followed two other AI additions: translation of natural language into shell commands, and a chat assistant panel. Before any of these, the company had worked on the terminal's basic UI. Anthropic's case study notes that the terminal had gone three or four decades without meaningful investment when Warp arrived in 2021.